**Structure of a Zoom granular scope**

A Zoom granular OAuth scope, as it appears in the Conference Room Connector and Contact Center address book tables of the Zoom plugin's granular scopes reference (Anthropic's knowledge-work-plugins repository), is a string of four parts separated by colons. The order is product prefix, action, resource and level.

```
crc:read:room:admin
contact_center:write:address_book:admin
```

In the first line the prefix is `crc`, the action is `read`, the resource is `room` and the level is `admin`.